Understanding how users behave over time takes 2-8 weeks and a group of 10-15 participants, according to the user-research skill of Anthropic's Design plugin. The method it recommends for this purpose is the diary study. Its upper bound of 8 weeks is the longest time given for any of the six research methods in that skill's table.